The `send` helper in the TypeScript reference custom tool loop for Claude Managed Agents (beta) wraps `sessions.events.send` and sorts failures three ways. An aborted signal, an error that isn't an `Anthropic.APIError`, or status 401 or 403 is rethrown. Status 408, 409, 429 or 5xx is retried after 10 seconds, and a missing status counts as 500. Any other status below 500 drops the event.

```typescript
if (signal.aborted || !(error instanceof Anthropic.APIError)) throw error;
const status = error.status ?? 500;
if (status === 401 || status === 403) throw error;
if (status < 500 && ![408, 409, 429].includes(status)) {
  console.log(`Send refused, so dropping it: ${error}`);
  return;
}
await sleep(10_000, undefined, { signal });
```